**Q: I heard the law firm Moritz uses Claude Tag. So it's reading client documents and lawyers' conversations, right?**

No. According to the Claude Tag guide for startups (November 13, 2026), Claude Tag can't access client documents or privileged conversations with Moritz's lawyers. It handles the administrative work around a case, such as follow-up questions, reminders and status updates.

Moritz is an AI-native law firm that promises same-day turnaround on contracts, against what Moritz cites as an industry standard of at least three weeks. Everything around the legal work, from intake and quoting to staffing and follow-up, lives in Slack, with a thread per matter and a channel per client.